The command-development skill in Anthropic's plugin-dev plugin gives five rules for writing questions that a Claude Code slash command asks through the AskUserQuestion tool. A question should be specific: "Which database?" rather than "Choose option?". Option descriptions should explain pros and cons. The question text should stand alone, and the wording should help the user make an informed choice. The last rule is concision, with headers (the short labels on questions) limited to 12 characters and descriptions to 1-2 sentences.